`~~category` is the placeholder pattern used in the files of the Engineering plugin, part of Anthropic's knowledge-work-plugins repository on GitHub. Two tildes followed by a category name stand for whatever tool the user has connected in that category. The plugin's CONNECTORS.md file gives `~~source control` as its example: that placeholder might mean GitHub, GitLab, or any other version control system (VCS) that has an MCP server. The product it refers to depends on the user's own connection.